A failing test puzzles the maintainer of a genealogy research tool. The request declares the code execution tool as `code_execution_20260521`, and the custom census lookup lists that same value as a caller. The test expects the response to echo it, but the block names an older version.

The Claude API is working as designed. In `allowed_callers`, the array that restricts who can call a tool, `"code_execution_20260120"` and `"code_execution_20260521"` are both accepted and interchangeable. A request that uses either code execution tool version satisfies tools that list either caller, so this definition is valid:

```json
"allowed_callers": ["code_execution_20260521"]
```

Response blocks always tag the caller as `code_execution_20260120`, whichever version the request declared. The fix belongs in the test, which should expect `code_execution_20260120`, and the tool definition can stay unchanged.